Finding breaks between a general ledger (GL) and a subledger, tracing the root cause and routing the result for sign-off is the task of one financial-analysis template in Anthropic's `anthropics/financial-services` repository. The Claude Managed Agent receives a trade date and a list of classes through the steering event `Reconcile GL vs subledger, trade date <D>, classes: <list>`. Only one of its three worker subagents, resolver, has `Write`; reader and critic do not. That template is `gl-reconciler`.